"Conversion dropped 12%" reports a number without a cause, whereas "the coupon field fails 5x more for logged-out users" identifies what went wrong. That illustrative pair supports an argument about silent failures, which are failures that never threw an error. Error logs miss them because logs catch only code exceptions, the argument goes, and analytics tools return numbers alone. The claim comes from the Claude marketplace listing for the Fullstory connector, which says Fullstory shows what users actually experienced.